**Decision Guide: Matching a Shipping Task to the Voila API Plugin**

The Voila API plugin in the Claude plugin marketplace gives Claude knowledge of the Voila shipping API. Once it is installed, its listing says, users can ask Claude about any Voila API operation. The cases below match common tasks to what the listing offers.

**You want the courier chosen automatically.** Smart Shipping is the workflow defined as automatic courier selection. The listing's sample request for it reads "Create a shipment using Smart Shipping to a UK address".

**You need a different workflow.** Two others are supported, for a total of three: Manual Selection and Bulk Asynchronous processing. None of the listing's five sample prompts names either one.

**You want to see services and prices.** The suggested wording is "List available courier services and pricing for my parcel".

**You are connecting Voila to another platform.** The plugin documents third-party integrations with platforms like Sorted, Peoplevox, Mintsoft, Veeqo and JD. For Mintsoft there is a ready-made prompt, "Help me integrate Voila with Mintsoft".

**You need tracking updates through webhooks.** Try "How do I set up webhooks for tracking updates?"

**You are starting with authentication.** The listing proposes "Show me how to authenticate with the Voila API".

**You would rather call the skill by command.** Entering `/voila-api` invokes the plugin's skill directly.